`"drop_block"` is the value of `thinking.block_binding.prefix_mismatch_behavior` that lets a Claude API conversation continue after the advisor tool (beta) is removed or edited while thinking blocks are in the history. The edit invalidates those blocks, and this value makes the API drop them. Set it on the request that carries the change and on every later request in the conversation. The setting is in beta and needs its own header, shown here next to the advisor header in the Python SDK's `betas` argument:

```python
betas=["advisor-tool-2026-03-01", "thinking-binding-controls-2026-08-01"]
```